**My Claude Code sessions run long these days, often a whole afternoon on one project. Is there a feature I should be leaning on to get more out of them?**

Try subagents. They are one of the most practical ways to get more out of longer Claude Code sessions. A subagent is an isolated assistant that takes a task you delegate, works on it separately in its own context window, and returns just the information you need as a focused summary. For a long session, the benefit is that delegated work happens outside the main context window, which keeps that window clean and keeps your conversation focused.